**Counting tokens through Amazon Bedrock from C#**

A C# application that uses Claude through Amazon Bedrock and wants to count tokens with the Bedrock client depends on a feature that arrived on 2026-12-16. On that date the Anthropic C# SDK shipped token counting for the Bedrock client in Anthropic.Bedrock 1.2.0. A project pinned to 1.1.2 or an earlier version of the package predates that addition.